**Q: How much Claude for Government allowance do I have left, and what happens if I hit the limit?**

Check the **Usage** page in the web portal. To get there, open your agency's Claude for Government address followed by `/gateway` in a browser and sign in. Usage shows how much of your allowance you have used and when it resets.

If a limit fills, your access pauses until that limit resets, so the reset time on the page tells you how long the wait is. For questions about the allowance itself, ask your organization's owner.